**Q: Going through the Firecrawl plugin's tools for Claude. Which ones are the agent tools?**

Three of the Firecrawl plugin's tools carry the agent name: `firecrawl_agent`, `firecrawl_agent_status` and `firecrawl_agent_activity`. The first is named simply for the agent, and the other two add the suffixes `_status` and `_activity`. All three appear at the end of the 13-tool list on Firecrawl's Claude marketplace listing, after tools such as `firecrawl_search`, `firecrawl_scrape` and `firecrawl_gov_search`. Firecrawl is the Claude marketplace plugin for searching and extracting web data, and these three are the only tools in its list whose names include `agent`.